Double-counting can come from a bad join or from duplicate source records, and ruling it out is called deduplication. Unintended exclusions are caught by filter verification, which confirms that every WHERE clause and filter is correct. Missing values fall under null handling: null rates in key columns are checked, and nulls are appropriately excluded, imputed or flagged. These three items appear in the pre-delivery quality assurance checklist of validate-data, a skill in Anthropic's Data Analyst plugin.